Swapping Claude Sonnet 5.6 for Claude Mythos 5 in a Claude API request can change a setting the code never mentions: the default moves from `medium` to `high`. Claude Opus 5.6 and Claude Haiku 5.5 share Sonnet 5.6's `medium`, while Claude Fable 5.2 shares the `high` of Mythos 5. The setting is the effort parameter, and a blank for it in Anthropic's model comparison signals that a model lacks support for it.